Explore is a page, in beta, on the web and in the Claude desktop app where coworkers browse shared artifacts. On Team and Enterprise plans, an artifact that you share with everyone in your organization may also appear there. To keep it off Explore, open Share and turn off Show on Explore. After that, coworkers need the artifact's link in order to find it.